Switching a directory group from one level of Claude model access and usage limits to another takes two steps in Claude for Government: click **Remove** on the group's current mapping, then pick the group and the new tier and click **Add**. A group can't hold more than one tier mapping at a time. Adding the mapping moves the group's members, including people who already have accounts, to the chosen tier. Organization owners make these group-to-seat-tier mappings on the admin portal's Group mappings page.